People who create an account through the **Continue with Claude** dialog box (beta) come back by way of your login page's Claude sign-in button, so make it visible to all visitors before asking for a connector review. Check the OAuth app as well. Usually no other review should be pending, including a previous connector request. If the app is in **Testing**, publish it for review, and if only your organization can use it, open it up. Proceed once the status is **Active** and **Who can link** reads **Any Claude user**.